**Reference card: tool fields in the Claude Messages API, in order of appearance (Python SDK)**

**1. In the request: tool definitions.** A function of your own is a client tool, run by your application. It is passed in `tools` with an `input_schema` that describes its arguments:

```python
{
    "name": "get_weather",
    "description": "Get the current weather for a given location.",
    "input_schema": {
        "type": "object",
        "properties": {"location": {"type": "string",
                       "description": "City and state, e.g. San Francisco, CA"}},
        "required": ["location"],
    },
}
```

Web search, a server tool that Anthropic runs, is shorter. Anthropic's minimal example, sent with `model="claude-opus-5-6"` and `max_tokens=4096`, has neither `description` nor `input_schema`:

```python
{"type": "web_search_20260209", "name": "web_search"}
```

**2. In the response: the signal.** `stop_reason: "tool_use"` tells your code that a client tool call is waiting. `response.content` then contains at least one block of type `tool_use`, and possibly several.

**3. In each `tool_use` block: three attributes.**

- `name` identifies the tool to run.
- `input` holds the arguments. For "What's the weather in San Francisco?", `claude-opus-5-6` produced `{"location": "San Francisco, CA"}` for `get_weather` in Anthropic's example.
- `id` labels this particular call.

At this point your application runs the function.

**4. In the next request: the `tool_result`.** With `tool_use` as the block from step 3 and `weather` as your function's output:

```python
messages += [
    {"role": "assistant", "content": response.content},
    {"role": "user", "content": [
        {"type": "tool_result", "tool_use_id": tool_use.id, "content": weather}]},
]
```

`tool_use_id` takes the value of the call's `id`, and that pairing links the output to the call. Order matters: Claude's earlier content comes first as the `assistant` message, and the `user` message containing the result follows it.